**Lab notebook: four dead ends while wiring up Continue with Claude**

Goal: sign-up from our Claude connector, in which Claude's dialog box offers **Continue with Claude** and the person is sent through our authorization server. Signing in with Claude is a beta service that might not suit production use.

**Entry 1.** A contractor outside our Claude Console organization reached Claude's approval page and read "Can't sign in to" followed by our app's name. The app's **Who can link** setting was limited to our organization, and the remedy is opening the app to other people. An approved app would let anyone in after a few minutes. Ours isn't approved, so only test users can sign in until Anthropic approves it, and members who aren't test users lose sign-in. We added six members as test users in the same save; the cap is 10.

**Entry 2.** The contractor still failed, with **Who can link** reading **Test users only**. We had left him off. Putting his email address on the **Test users** list solved it.

**Entry 3.** He submitted a form on our page and the browser went nowhere. Our Content Security Policy has a `form-action` directive, which can block the redirect. It needed two additions: `https://auth.claude.com` and the origin of Claude's `redirect_uri`.

**Entry 4.** He got back to our server, but Claude's request had vanished. Two things can cause that. A session cookie marked `SameSite=Strict` has to become `SameSite=Lax`, and ours was already `Lax`. The real cause was that our server resets the session at login, so we now carry the request over to the new session.